**Q: We start every Claude Code self-hosted runner on an empty disk. New sessions take minutes to come up, and oddly, resuming an old session is just as slow. Why would a resume be slow?**

A fresh clone is one cause, and it hits both cases. On a fleet that starts each runner on an empty disk and has no `checkout` hook, the runner clones the session's repositories afresh before it starts Claude Code. A session that resumes on an empty disk has to wait for the same clone again.

Watch the `claude_code_self_hosted_runner_session_init_duration_seconds` metric to see how long starts take. If your runner does have a `checkout` hook, the hook runs in place of the runner's clone, so examine the hook instead. Self-hosted environments are in public beta on Team and Enterprise plans.